**Q: Taskaid search through Claude: keywords only?**

No, text is one of four ways to search. With the Taskaid task-management workspace connected, Claude can search your tasks by state, by list, by text or by day. You might ask for the tasks in one particular list, the tasks for Thursday, or any task that contains the word "invoice." Beyond searching, Claude can read a single Taskaid task in full, and that includes the note attached to it. So after a search turns up the task you were thinking of, Claude can open it and tell you what its note says.